Output handling takes one of two forms after Text Completions code is ported to Messages in the `anthropic` Python SDK 1.x. If the old call passed `stream=True`, the replacement is `client.messages.stream(...)` together with its `text_stream`. If the old code waited for the whole result and read `completion.completion`, the new code assembles that string from content blocks, keeping only those of type `"text"` in `message.content`:

```python
# 0.x
print(completion.completion)

# 1.x
print("".join(block.text for block in message.content if block.type == "text"))
```